**Design note: what runs where when using Claude's tool search tool**

The tool search tool on Claude Platform lets an agent carry hundreds or thousands of tools while Claude discovers and loads only what a request calls for. This note describes how the work is divided between the application and Anthropic.

**The application supplies the catalog.** Deferring a tool keeps it out of Claude's initial context, but its definition still travels in the request. The `tools` array contains a search tool and every tool definition, with `defer_loading: true` on those that should not load at the outset.

**Anthropic runs the search.** Tool search is a server-side tool. When Claude issues a query, the API finds the matches and returns them as `tool_reference` blocks, which stand in for tool definitions. Up to 5 come back by default, although Claude may set a `limit` in the search input. The API then turns the references into complete definitions automatically, and Claude chooses among them. A custom client-side search is also possible for developers who want to write that step themselves.

**Data handling.** The tool is eligible for zero data retention (ZDR), though restrictions apply to Covered Models. Definitions sent with a request are searched in memory for that call, and nothing is kept once the response has been returned.

**Expected saving.** Definitions for a typical GitHub, Slack, Sentry, Grafana and Splunk setup can occupy about 55k tokens. Loading only the 3–5 tools a request needs typically shrinks that by more than 85 percent.